A small game studio's producer, Kenji, wants help writing posts for the studio's Discord community. He asks whether a writing tool would need to log in to the studio's account, and whether it could post something by itself.

With Discord Messages Skills by Automations.app, a plugin in the Claude marketplace, the answer to both questions is no. The plugin contains 15 skills, and they are instruction-only: there is no account connection and no sending. What the skills produce is draft text, covering channel messages, announcements, replies, forum posts, event reminders and community notices. Since the plugin never sends a message, getting a draft into Discord remains Kenji's own step. The skills were developed independently by Automations.app, and Discord does not sponsor or endorse them.